A cache hit in Claude's prompt caching requires a 100 percent identical prompt segment. The comparison covers all text and all images from the start of the prompt through the block marked with `cache_control`, that block included. A hit affects only how the input is processed. Output token generation is untouched, so the response matches what the same request would return with prompt caching switched off.